**Tables of contents are for human readers. Any point in adding one to an Agent Skill's reference file, and at what length?**

Claude benefits as well, and the threshold is 100 lines: a reference file longer than that should open with a table of contents. Claude sometimes previews a file with a partial read, and a list at the top shows it the full scope of what the file offers even then.

```markdown
# API Reference

## Contents
- Authentication and setup
- Core methods (create, read, update, delete)
- Advanced features (batch operations, webhooks)
- Error handling patterns
- Code examples

## Authentication and setup
...

## Core methods
...
```

From that list, Claude can go on to read the entire file or jump to the particular part that the task requires.